An elevator-dispatch simulator's maintainer spent a morning chasing a "bug" that a parallel Claude worker reported and that turned out not to exist. A second opinion built into the run would have helped.

Claude Platform's orchestration mode example uses fan-out followed by verification. When the first wave of subagents has finished, a second wave runs through the same subagent code, and each verifier attempts to refute one result. In the Python version, the verifier prompt says to "try to REFUTE it", to re-derive the claims with bash instead of trusting them, and to "Default to refuted if uncertain." The verdict arrives through the `report_findings` tool with a summary of `refuted: <why>` or `confirmed: <why>`.

Refuted results are not dropped. The orchestrator, meaning the main agent, receives every original result alongside its verdict and weighs the pair. The extra wave adds to token usage.